**Getting a plugin skill's text reply in Python**

To see the text that Claude produces when the `greet` skill of `my-plugin` runs, a Python program filters the message stream twice. It first keeps messages that are `AssistantMessage` instances, then prints `block.text` for every `TextBlock` in `message.content`. The stream comes from an `async for` loop over the Claude Agent SDK's `query()`, given the prompt `/my-plugin:greet` and a `ClaudeAgentOptions` that loads the plugin.

```python
import asyncio
from claude_agent_sdk import query, ClaudeAgentOptions, AssistantMessage, TextBlock


async def greet():
    options = ClaudeAgentOptions(plugins=[{"type": "local", "path": "./my-plugin"}])
    async for message in query(prompt="/my-plugin:greet", options=options):
        if isinstance(message, AssistantMessage):
            for block in message.content:
                if isinstance(block, TextBlock):
                    print(block.text)


asyncio.run(greet())
```